**Q: I'm new to this. Is there a way to make the decks and designs that Claude creates in Claude Desktop on 3P use our company's colors and logo?**

Yes, with a design system. In Claude Desktop on third-party (3P), a design system is a folder of plain files that holds your brand: colors, type, logos, and rules. Claude draws on it when it makes designs and slide decks.

You need Claude Desktop 5.11492.0 or later. The **Artifacts** setting has to be on, together with **Design**, **Slides**, or both. Versions before 6.6395.0 are stricter: **Design** must be on there, so turning on **Slides** alone isn't enough. Design and Slides are off by default, so an administrator has to turn them on first.